# Before and after: Claude Code for cloud-provider, API-key and non-interactive use

Claude Code can be used through cloud providers such as Bedrock, Vertex AI and Foundry, with an API key, or without an interactive terminal. This comparison sets out what versions 2.1.243 and 2.1.246 changed for those setups.

**Starting a code review.** Version 2.1.246 extended the places where Claude can start `/code-review` on its own initiative. It can now also do so on Bedrock, Vertex AI and Foundry, through the Claude apps gateway, and in sessions where telemetry or non-essential traffic is disabled.

**Choosing a model.** The `/model` picker comes with a built-in lineup. As of 2.1.243, the `modelPicker` setting supplies an ordered, labeled list that is either added to that lineup or takes its place, and its entries may use any id spelling, Vertex and Bedrock ids included.

**Caching prompts.** Also in 2.1.243, API-key and cloud-provider users received two settings for cache lifetime, `promptCacheTtl` and `subagentPromptCacheTtl`. Together they allow a 1-hour prompt cache on the main conversation with subagents remaining at 5 minutes.

**Surviving a dropped response.** Non-interactive sessions are those run with `-p`, through the SDK or as cloud sessions. Before 2.1.246, a response cut off mid-stream by a server error, connection loss or stall ended with an error. From that version on, the session automatically continues the response.